Volunteers at a thrift shop photograph donated clothes, and a pricing agent on Claude Haiku 4.5 works through the pictures while looking up comparable items with a tool. The developer assumes the model's sense of remaining space covers text only and starts building a separate tally for photos.

The tally is redundant. Context awareness, by which the Claude API automatically tells the model its total and remaining context, includes image tokens in its budgets. The total arrives in the system prompt:

```xml
<budget:token_budget>200000</budget:token_budget>
```

That 200k figure matches the context window available to the request, and it is the same on both context-aware models, Claude Haiku 4.5 and Claude Sonnet 4.5. The usage update injected after each tool call counts the photos as well. Other models receive no such tags, and Claude Sonnet 4.5 is retired on Anthropic-operated platforms.